"Connection failure" is one of three connection-level delivery errors for a Claude API OpenTelemetry destination, and it likely means that the API couldn't connect to the endpoint. "TLS failure" points to a TLS problem, for example with the endpoint's certificate. "Timeout" indicates that the endpoint didn't respond in time. The limits are 5 seconds for the TLS handshake, 5 seconds for the response headers, and 10 seconds in total for each delivery, including any resend.